Indemnification provisions, insurance requirements and affected contracts are what Claude looks for in a contract lifecycle management (CLM) system during an incident. The same rapid scan of every connected source covers incident emails, live chat discussions and escalations, scheduled response meetings on the calendar, and documents holding policies, response plans and insurance coverage. It starts from the user's incident topic or description and ends in an actionable brief, following `/brief incident [topic]` in the `/brief` skill of Anthropic's legal plugin (anthropics/knowledge-work-plugins).